Two jobs can land on an administrator's desk together: a certificate renewal check that is due, and a report that someone exposed one of the credentials of the company's MCP tunnel in Claude Enterprise. The report wins. Whether the tunnel is a standard one or still from the research preview, the task that comes ahead of all other maintenance is responding to the credential leak.